One Python call can connect Linear over MCP, keep the agent toolset, and disable web search and web fetch for a session in the Claude Managed Agents beta. The session needs to be `idle`, and tools or servers missing from the arrays are dropped, because both are full replacements.

```python
client.beta.sessions.update(session.id, agent={
    "tools": [
        {"type": "agent_toolset_20260401",
         "default_config": {"permission_policy": {"type": "auto"}},
         "configs": [{"name": "web_fetch", "enabled": False},
                     {"name": "web_search", "enabled": False}]},
        {"type": "mcp_toolset", "mcp_server_name": "linear"},
    ],
    "mcp_servers": [{"type": "url", "name": "linear", "url": "https://mcp.linear.app/sse"}],
})
```

The name `linear` links the toolset entry to the server in this `client.beta.sessions.update()` request.